**I'm writing code that branches on who made a request in Claude Managed Agents on Amazon Bedrock. What callers can show up, and what should my fallback branch do?**

The beta API describes the caller that made a request with `BetaManagedAgentsCallerIdentity`, a union of four types:

- `BetaManagedAgentsPersonActor` for a person
- `BetaManagedAgentsRoleActor` for an IAM role
- `BetaManagedAgentsIAMUserActor` for an IAM user
- `BetaManagedAgentsRootUserActor` for an AWS account's root user

For the fallback branch, Anthropic's API reference gives this instruction: "Treat a `type` you don't know as an unknown caller." Your code should handle the four kinds above and record any unrecognized `type` as unknown.